Hiroshi leads a customer support team and wants a summary of open issues every week. He is unsure how to hand such a job to an AI agent: must he script each step himself, and will he lose sight of what happens once it starts?

With Claude Cowork, Anthropic's knowledge work agent, he does not have to plan the steps. Anthropic's June 5, 2026 article says the user describes three things: the goal, the desired outcome and the cadence, meaning how often the work should happen. Claude then lays out the steps and does the work, keeping the user along every step of the way. Hiroshi could state the goal as tracking open issues, the outcome as a written summary, and the cadence as weekly. Claude would produce the plan and carry it out with him involved throughout.